**Q: When a Claude Code hook blocks something, I always get a message explaining it, correct? My `ConfigChange` hook shows nothing, so I figure it isn't blocking.**

That conclusion doesn't follow. On most events, a blocking error does show up in the transcript view (opened with `Ctrl+O`) as the message that came with the block, for example `Blocked: rm commands are not allowed`. A few events are exceptions, and `ConfigChange` and `Elicitation` are among them: there you see no message when the hook blocks. For execution details on such a hook, read the debug log. Running `/debug` mid-session enables logging and helps you find the log path.